**Q: Can the Claude apps gateway defend itself if our identity provider goes rogue and starts vouching for the wrong people?**

It can't, and its threat model puts that case out of scope. The Claude apps gateway signs developers in through your OpenID Connect (OIDC) provider, such as Okta, Microsoft Entra ID, or Keycloak. That provider signs the id_tokens the gateway trusts, so a malicious OIDC provider can assert any identity. The provider is part of your infrastructure, and securing it is your responsibility. A compromised gateway host is the other threat that the design leaves to you for the same reason.